**Where do I see what Claude has remembered about me, and can I remove things?**

Open Settings > Your Claude and look under Topics. Everything Claude remembers is listed there, and you can edit or delete any item. Editing lets you change an entry that is wrong or out of date, and deleting takes it out. Claude's memory works across chat and Cowork in the cloud, and what Claude remembers in chat carries into Cowork, so the Topics list is where you control what comes with you from a conversation into a task.